Users of a science-fair project helper report that it looks frozen. The reasoning panel opens, stays blank for a while, and then fills in. The developer suspects a dropped connection and considers adding a retry.

The app streams from the Claude Messages API with `thinking` set to `{"type": "adaptive", "display": "summarized"}`, which asks for a summary of Claude's reasoning. On Claude Opus 5.6 and Claude Sonnet 5.6, that summary arrives after the reasoning ends, so a pause before it is expected. Any `thinking_delta` events sent during the pause have an empty `thinking` string. Timing depends on the model: on some, the summary streams while Claude thinks.

On these two models the helper should keep reading the stream, show a "thinking" indicator once the thinking block starts, skip the empty deltas, and replace the indicator when text appears.